Editors at a subtitle production shop can toggle which tools their assistant may use, and the toggle fires its update immediately, even while a job is in progress. The developer needs to know when that update is allowed.

A Claude Managed Agents session must have the status `idle` before `sessions.update()` changes its agent configuration, meaning `agent.tools` or `agent.mcp_servers`. `idle` means the agent has stopped and is awaiting input. A session that is `running` has to be interrupted first.

Interrupting automatically has a cost worth checking. With async tools, `running` can mean that the agent is only waiting for a call, and an interrupt ends that work. A session that looks quiet may still have a call outstanding. For the subtitle shop, an urgent toggle can interrupt and then update, while a routine one can be held until the session becomes `idle`.